Why might the Anthropic CLI (`ant`) ignore Amazon Bedrock settings? Something earlier matched. Ahead of Bedrock, in order, come `ANTHROPIC_API_KEY` or `--api-key-stdin`, `ANTHROPIC_AUTH_TOKEN` or `--auth-token-stdin`, a profile named by `--profile` or `ANTHROPIC_PROFILE`, Workload Identity Federation env vars, Claude Models on Google Cloud (Anthropic managed), Claude Platform on AWS, and Microsoft Foundry. Only the active or default profile on disk ranks lower. This is `ant`'s first-match-wins credential order, in which `--profile` (from 2.17.0) beats the key and token environment variables.